The marketing lead at a furniture maker wants understated, professional captions on a brand film, then asks whether they could also flash up one word at a time. In the QuickDesign skill (anthropics/claude-plugins-community), those two wishes belong to different presets of `quickdesign video subtitle`. The `minimal` preset uses Inter at size 60, eight words per line and no animation, and is meant for editorial and brand ads. The skill's auto-subtitle reference warns Claude against adding `--words-per-line 1` to it, because single-word lines defeat that style's purpose; they are a `tiktok` style choice, and the `tiktok` preset already shows one word per line.

For the calm look:

```bash
quickdesign video subtitle ./final.mp4 --style minimal -o ./final-subbed.mp4 --wait
```

For single-word pop:

```bash
quickdesign video subtitle ./final.mp4 --style tiktok -o ./final-subbed.mp4 --wait
```